**Do I have to sit and watch Claude in Chrome while it works? And is it any use for developers?**

Constant watching isn't required. The Claude in Chrome extension can run tasks in the background, so you start a workflow, move on to something else, and Claude completes it while your attention is elsewhere. It does still stop for you before sensitive actions such as purchases. For developers, the extension works with Claude Code, connecting development workflows to Chrome so that Claude can test and iterate with you. Anthropic suggests this route when you are building the site that you are testing.